`server-side-fallback-2026-07-01`, like its June counterpart `server-side-fallback-2026-06-01`, does double duty: a Claude API request that carries either one already meets the beta header requirement for fallback credit. That Messages API beta lets a retry on another model redeem a token from a refusal and avoid paying to cache the conversation twice. Three more platforms list these two headers for it: Claude Platform on AWS, Claude Models on Google Cloud (Anthropic managed) and Microsoft Foundry. No other platform lists them.